A bad `TUNNEL_TOKEN` ranks among the common reasons an MCP tunnel on Claude Platform (research preview) won't connect. The token can go wrong in three ways: it is missing, it has expired, or it was copied incorrectly. Begin the diagnosis with the logs of cloudflared, the component that makes the outbound connection to the tunnel edge.